`TryGetHeaderValues` reads a named header from a raw response in the Claude C# SDK, meaning the HTTP response obtained through `client.WithRawResponse`. The method takes the header name and an `out` variable that receives the values, and its result can be tested in an `if` statement. This snippet prints a rate limit header from a raw response named `response`, joining its values with commas.

```csharp
if (response.TryGetHeaderValues("anthropic-ratelimit-requests-remaining", out var values))
{
    Console.WriteLine(string.Join(", ", values));
}
```